`what-if-the-tactician-built-this` is the skill inside the Claude marketplace plugin What If the Tactician Built This, from Lex from SigmaStudioz. Its description names specific situations in which to load it. Among them are a renewal ultimatum and a major customer who threatens to leave over price. Both fall under the skill's broader stated use, which is negotiation strategy when the counterparty can respond and a deadline constrains the next move.